**Q: Refresh token, client ID, client secret, scopes. What's the Go struct layout for these on a Managed Agents vault credential?**

They go in the `Refresh` field of the MCP OAuth credential that you add to a vault (the Claude Managed Agents store for MCP server credentials). Its type is `anthropic.BetaManagedAgentsMCPOAuthRefreshParams`:

```go
Refresh: anthropic.BetaManagedAgentsMCPOAuthRefreshParams{
    TokenEndpoint: "https://slack.com/api/oauth.v2.access",
    ClientID:      "1234567890.0987654321",
    Scope:         anthropic.String("channels:read chat:write"),
    RefreshToken:  "xoxe-1-...",
    TokenEndpointAuth: anthropic.BetaManagedAgentsMCPOAuthRefreshParamsTokenEndpointAuthUnion{
        OfClientSecretPost: &anthropic.BetaManagedAgentsTokenEndpointAuthPostParam{
            ClientSecret: "abc123...",
        },
    },
},
```

`TokenEndpoint`, `ClientID` and `RefreshToken` are plain strings. `Scope` is one string wrapped in `anthropic.String`, with the scopes separated by a space in this Slack example. The secret is nested one level down: `TokenEndpointAuth` is a union, and its `OfClientSecretPost` variant holds `ClientSecret`.